**Question:** Our FAQ bot deliberates over store hours. How do I tell Claude to ease off? We use several models, Claude Sonnet 5.6 among them.

**Answer:** To reduce adaptive thinking (Claude's per-request reasoning) on all turns, add this to the system prompt:

```text
Thinking adds latency and should only be used when it will meaningfully improve answer quality, typically for problems that require multistep reasoning. When in doubt, respond directly.
```

For a single turn, close the user message with `Answer directly without deliberating.`

Treat Claude Sonnet 5.6 separately. Asking that model for a direct answer can cause mistakes in multistep calculations. To cut its thinking, start the conversation with the system prompt text from the Claude Sonnet 5.6 prompting guide.